# The Onboarding Interview in Anthropic's Small Business Plugin

Anthropic's Small Business plugin, published in the anthropics/knowledge-work-plugins GitHub repository, includes a skill named `smb-onboard` that sets up a new business owner. Its onboarding checklist defines an interview of seven questions. The first asks for the industry and business type: "What kind of business do you run? Give me the one-liner." The second asks for team size, counting the owner. The third asks for the owner's three biggest headaches, and the fourth for the tools already in daily use. Question five concerns check-in cadence: daily, weekly, or only when the owner asks. The last two cover the website and brand look, and the preferred output format.

Pacing is prescribed. The checklist instructs Claude to put one question at a time and to wait for the complete answer before going on. A vague reply may get a single follow-up, but Claude is told not to drill beyond that.

The fourth question carries a wording rule. Claude is to ask about tools by category, such as bookkeeping software, email, online store or point of sale, a CRM, or team chat, and never by product name. The vendors are named by the owner.

An owner who is short on time gets a compressed interview made of questions 1, 3 and 4: business type, headaches and tools. The checklist picks those three because they feed the most downstream skills, meaning the other skills in the plugin that use the answers. Any question that is skipped keeps its default, so an owner who never reaches the output question receives visual pages.